Rafael is wiring a chat window for a travel agency. It must load what has happened so far, pass along what the customer types, and show replies as they come in.

Claude Managed Agents on Amazon Bedrock handles all three through a session's events, with one endpoint per job:

```
GET  /anthropic/v1/sessions/{session_id}/events
POST /anthropic/v1/sessions/{session_id}/events
GET  /anthropic/v1/sessions/{session_id}/events/stream
```

The first lists the session's events, the second sends events to the session, and the third streams them. Listing and sending share a path and differ only in the HTTP method, while streaming adds `/stream` after `/events`. When Rafael reads from the list or the stream, his code should accept both `user.tool_result` and `agent.tool_result`, since the result of a built-in tool call can arrive as either event.